`source` is the string that identifies where the content of a Claude API `search_result` block came from, and citations to the block carry its value. A URL is valid, but the field isn't limited to URLs. Any stable string works, so an internal identifier is acceptable too. Both of these are legitimate values:

```json
"source": "https://example.com/article"
```

```json
"source": "kb://article-1234"
```

The field is required whichever form is used.